**I've been comparing Modal, Daytona and Namespace for sandboxing. Has any of them written up how to plug into Claude Managed Agents?**

All three have. So have Blaxel, E2B, and Superserve, if you want to widen the comparison. Each publishes its own guide to using its platform as a self-hosted sandbox, the beta Managed Agents option that moves an agent's tool execution out of Anthropic-managed cloud sandboxes and into infrastructure you control.

- Modal: https://github.com/modal-labs/claude-managed-agents-modal-sandbox
- Daytona: https://www.daytona.io/docs/en/guides/claude/claude-managed-agents
- Namespace: https://namespace.so/docs/integrations/claude
- Blaxel: https://docs.blaxel.ai/Tutorials/Claude-Managed-Agents
- E2B: https://e2b.dev/docs/agents/claude-managed-agents
- Superserve: https://docs.superserve.ai/integrations/managed-agents/claude-managed-agents

The providers publish these guides for their own platforms. Anthropic's self-hosted sandboxes pages describe how to build a worker on any sandboxing platform, with or without a vendor guide.